Vague communication about privacy from another large language model provider left one company unable to assure its customers that their data was secure, even though it had been told images would stay private. Its CTO said the privacy-centric architecture and transparent approach of Anthropic and Amazon Bedrock were different: "we trust there are no data leaks, and can communicate that trust to our clients." This account comes from Olivier Grenet of Wedia, the digital asset management company, who named privacy as the reason for partnering with Anthropic.